**Q: I've always assumed one really well-written prompt should cover any topic. Why would my Claude video script generator need more than that?**

One generic prompt used for very different requests tends to give mediocre results that don't match the content's natural style. Compare two topics a user might enter. "Programming" calls for an educational script with clear definitions, examples and structured explanations. "Surfing" calls for an entertainment-focused script with engaging hooks and trendy language, and technical definitions would be out of place.

A routing workflow avoids this weakness. It categorizes the topic first and then sends it to a pipeline specialized for that category, so the programming script teaches and the surfing script entertains.